A regulatory counsel is preparing to escalate a late policy fix to the general counsel, but nobody has confirmed that the underlying rule is still in force as published. He wants to know how the tracker treats the item meanwhile.

For a gap resting on an unverified rule, the gap-surfacer skill in Anthropic's claude-for-legal regulatory-legal plugin tells Claude to mark it 🟡 "Review needed" with this note: "If this rule is in force as published, this would be overdue by [N] days. Verify rule status before escalating." The item is routed to `watch`, the category for items with a revisit date, instead of the active overdue or due-soon buckets. The `watch` revisit cadence forces a rule-status check before the item can resurface as a compliance gap. His next step is confirming the rule's status.